**Diffing the two phase events for Managed Agents workflow runs: same payload, or is there a difference I should model?**

They differ by one field. In Claude Managed Agents (beta), a dynamic workflow run can be divided into phases. Both `workflow_run.phase_started` and `workflow_run.phase_ended` carry `workflow_run_id` (which run) and `workflow_run_phase_id` (which phase). Only `workflow_run.phase_ended` adds `phase_started_id`, which ties that end to its start.

Use `phase_started_id` for the pairing rather than position or arrival order. Today phases run one at a time, in the order of the run's `phases` list and each at most once, but the API doesn't promise this. A sound model accepts several open phases at once, a started phase missing from the list, and listed phases that never start.